The `split`, `meta` and `attachments` fields are optional parts of `Example`, the type for one eval row in the hillclimb state schema (v2) of the claude-api skill's eval reports.

```ts
split?:       "train" | "val" | "test",
meta?:        { [k]: any },
attachments?: Attachment[],
```

`split` accepts exactly those three strings. `meta` is an object for arbitrary sidecar data. `attachments` lists input artifacts, and the report's transcript view renders them above the first user turn.